Marisol runs a small team that packages MCP servers for corporate customers, and she wants a dedicated space in the MCP community to talk about it. She suspects an existing group already covers part of the ground and wonders whether that will count against her.

The Model Context Protocol handled this through SEP-1302 (created 2025-08-05, status Final), which formally defined Interest Groups (discussion of problems) and Working Groups (deliverables). It placed questions such as "flag potential overlap with other IG's" in the group creation templates. Those questions were meant to keep boundaries between groups clear and to let community moderators and maintainers centrally decide the right layers of abstraction. Under that design, Marisol names the neighbouring groups openly in her template so moderators can judge the fit. SEP-1302 is a historical record of the accepted design, so later governance changes are not reflected in it.